"Represent the query for retrieving supporting documents: When is Apple's conference call scheduled?" is the string Voyage AI embeds when a developer sends only "When is Apple's conference call scheduled?" and marks it as a query. Text marked as a document receives a different prefix, "Represent the document for retrieval: ". These prompts are added ahead of the text prior to embedding, and the `input_type` parameter selects between them with `"query"` or `"document"`.